One migration question for Claude Haiku 5.5 concerns the organization's arrangements and not its code: does it hold a commitment tied to Claude Haiku 4.5 traffic? If it does, capacity for the move has to be planned as a separate matter. The reason is a gap in support. Claude Haiku 5.5 does not support Priority Tier, the offering under which that commitment was made.